**Q: Can a Claude agent have its work checked automatically before I see it? I'm new to this.**

Yes. Claude Managed Agents has a feature for this called Outcomes, available through the Managed Agents beta. It adds a second agent to the session, called the grader, whose only job is to check the work of the first agent, the writer. You supply a rubric, which is a written statement of what "done" looks like and how to verify it. The platform then provisions the grader in its own context window, separate from the writer's. For a cited research brief, the rubric can have the grader fetch every cited URL, search each page for the quoted text, and score topic coverage against a checklist.